**`egressProxyPacUrl` with a slow script**

`egressProxyPacUrl` pins a PAC (proxy auto-configuration) script for Claude Desktop on 3P. In Claude Desktop 20.24353.0 or later, if that script takes more than 2 seconds to answer, new sessions use a proxy that the script named earlier for your inference endpoint. Requests fail if that proxy blocks the endpoint. A session connects directly if it starts before the script has named any proxy. It can also connect directly when the script allows `DIRECT` and the proxy accepts no connection.